**Briefing: checking earlier runs with the Common Room plugin**

Sellers often come back later with questions such as "did that go through" or "why did [contact] fail". The contact-actions skill in the Common Room plugin covers these even when the run was not started in the current conversation.

**Finding the records.** Claude reads commonroom_list_action_logs, the tool that returns action outcomes, in one of three ways: by `contactId`, by `mine`, or by `workflowId`. To get a workflow's ID, it looks the workflow up by name with commonroom_list_workflows. For a run Claude has just started, it reads the same logs with the runId, following `nextCursor` until `hasMore` is false, since one run can hold up to 1,000 contacts.

**Timing.** Outcomes come in after a run begins, so a fresh run may show mostly pending contacts. In that case Claude tells the seller and offers to look again.

**Format.** Earlier runs are summarized the same way as new ones. The summary gives the runId, destination and number of contacts, the Succeeded, Failed and Pending counts, and a table of failure reason, contacts and fix. Claude reports no reason that the log does not show.

**Permission problems.** When the answer to "why did it fail" is about access, the skill names a fix for each case. An action category that is not allowed has to be allowed by a workspace admin. A sender that is not allowed is replaced with another the seller may use. A permission-denied failure means the seller needs export permission from an admin.